**Upgrade path: growing a cached Claude chatbot from two breakpoints to four**

A travel-planning bot on the Claude Messages API starts with two prompt cache breakpoints, meaning two blocks that carry `"cache_control": {"type": "ephemeral"}`. It later gains tools and a library of destination guides.

**Starting point.** One marker goes on the final block of the final message on every turn. The system then locates the longest run of blocks already cached and reuses it, so the chat is cached incrementally. The other marker goes on the system message. Its job is recovery: if the system message is evicted after going unused for over 5 minutes, the next request restores it.

**Step 1: add the tools.** Place a marker on the last definition in `tools`. This becomes breakpoint 1.

**Step 2: keep the instructions apart.** The static instructions stay in their own `system` text block with their marker, as breakpoint 2.

**Step 3: add the guides.** Put the retrieved destination guides in a second `system` text block with a marker, as breakpoint 3.

**Step 4: keep moving the last marker.** The text block of the final user message in `messages` is breakpoint 4. The request now uses all four breakpoints.

**What the upgraded bot reuses**

| Change between requests | Segments reused |
|---|---|
| New turn appended, earlier content unchanged | All four |
| Conversation changed, everything else the same | Tools, instructions, guides |
| Guides updated, tools and instructions the same | Tools, instructions |

**Check.** Send a follow-up that only adds a user message and carries breakpoint 4 on it. Usage should report the tools, instructions, guides and previous conversation under `cache_read_input_tokens`, the prior assistant turn plus the new message under `cache_creation_input_tokens`, and an `input_tokens` value close to 0.